**Once the handoff summary is done, does the ai-tool-handoff skill just tack on the same five next-step options every time?**

No, the options are supposed to be tailored. The ai-tool-handoff skill in the corporate-legal plugin of Anthropic's claude-for-legal repository tells Claude to close with the next-steps decision tree defined in the `## Outputs` section of CLAUDE.md, and to customize the options to what the skill just produced. The five default branches are draft the X, escalate, get more facts, watch and wait, and something else, and the skill calls them "a starting point, not a lock-in." The choice among them stays with the attorney: "The tree is the output; the lawyer picks."